**Q: Launching a new product next quarter. Which numbers show that the launch campaign worked?**

Five metrics apply to a product launch campaign, according to the campaign-plan skill in Anthropic's marketing plugin (anthropics/knowledge-work-plugins):

- Signups or trials measure adoption of the new product.
- Activation rate tracks users who complete the key first action.
- Media coverage counts earned media hits.
- Social buzz covers mentions, shares and the engagement spike.
- Feature adoption measures usage of the specific launched features.

Three of these describe what users do with the product, namely signups or trials, activation rate and feature adoption. The other two, media coverage and social buzz, describe the attention that the launch receives.